The incoming oncall for a payments service reads that an alert needs follow-up, then spends ten minutes searching Slack for the conversation about it. The handoff report template of the `oncall-handoff` skill, in the claude-tag-oncall plugin, addresses this with a linking rule. Anything a reader might want to open gets a link: incidents, threads, monitors, changes and tickets. Three kinds of entry have a firm requirement. Each incident block, each open item and each row of the alerts table links the Slack thread where it was handled, and adds the incident channel, the short-lived channel opened for an incident, when one exists. An open item takes this form:

```
<item> — <next step, imperative> — <who, plain-text name/team> — <thread link>
```

In the alerts table, the thread link sits in the verdict column or in a dedicated link.